A product manager studies how her research team works inside a Claude project: do they hold a few long conversations or open many short ones? She has been counting threads by hand.

Two fields of Get Project Usage, the beta Claude API endpoint `GET /v1/organizations/analytics/projects` (Claude Enterprise plan, `read:analytics` key scope, new projects experience), supply the figures. `distinct_session_count` is the number of sessions that made at least one request to Claude, where a session is the project chat or a thread. A failed or cancelled request counts only if its list price is above zero. `message_count` is the number of messages users sent in the project on the requested day.

Her code has to handle a missing session figure, because `distinct_session_count` is null on aggregated rows where a distinct count cannot be computed.